A code reviewer has an hour to look over a colleague's ticket bot. She wants to start with how the app gets permission from the issue tracker and where incoming requests are routed, and she needs to know which files to open.

Two files cover this in the Linear × Claude Managed Agents quickstart, found in `managed-agents/linear` of the anthropics/claude-quickstarts repository. The first is `src/oauth.ts`, which implements Linear OAuth, the authorization flow through which a workspace installs the bridge. It uses `actor=app` and a single-use `state`, and it also contains the token store.

The second is `src/main.ts`, which holds the Bun server and its routes. The bridge's routes include `/linear-webhook` for Linear mentions, `/managed-agents/webhook` for the `session.status_idled` event and `/oauth/authorize`, which has no login in front of it.